A `DELETE` request to `/v1/compliance/apps/sessions/remote/` followed by a session ID removes that Claude Tag session through the Compliance API. The endpoint is in beta and needs the Enterprise plan with the API enabled. Send it once per ID, with a Compliance Access Key that has the `delete:compliance_user_data` scope stored in `ANTHROPIC_COMPLIANCE_ACCESS_KEY`:

```bash
curl --request DELETE "https://api.anthropic.com/v1/compliance/apps/sessions/remote/cse_01SdWvXyZaBcDeFgHjKmNp9Q" \
  --header "anthropic-version: 2026-10-21" \
  --header "x-api-key: $ANTHROPIC_COMPLIANCE_ACCESS_KEY"
```

A `200` response confirms the deletion, and it can't be undone.